**Continuing a paginated list in MCP**

To get results that begin after a given position in a paginated list, a Model Context Protocol (MCP) 2026-07-28 client sends an opaque string such as `"eyJwYWdlIjogMn0="` in the `cursor` param. A server that receives it should start its results after that cursor. The client may omit `cursor`, but it cannot omit `_meta`, the request metadata typed as `RequestMetaObject`, which carries keys such as `"io.modelcontextprotocol/protocolVersion"` and `"io.modelcontextprotocol/clientCapabilities"`. The interface that combines the two fields is `PaginatedRequestParams`:

```typescript
interface PaginatedRequestParams {
  _meta: RequestMetaObject;
  cursor?: string;
}
```